**Checklist: moving a thinking workload to a different Claude model**

A team that changes the model behind a Claude API application should recheck its thinking setup before release. Thinking is the feature that lets Claude reason through a problem before it answers. It is stable on the Claude API, Amazon Bedrock, Claude Platform on AWS, Claude Models on Google Cloud, and Microsoft Foundry.

1. **Confirm support.** Supported models include `claude-opus-5-5`, `claude-sonnet-5-5`, and `claude-haiku-4-5-20251001`, among others.
2. **Review the `thinking` field.** This field configures the feature, and its values are interpreted per model. Check what the new model does with the value that the old code sends.
3. **Check display defaults.** The configuration has defaults for how thinking is displayed, so find out what applies when the request makes no choice. Cost is unaffected, because every `display` value produces the same bill.
4. **Check the limits.** Requests that use thinking are subject to certain limits. Also review `max_tokens`, a hard cap on thinking and text combined. A value that is too low cuts off the answer.
5. **Recalculate context use.** Thinking occupies part of the context window, and models differ in which thinking blocks from earlier turns they retain. A retained block counts as input at the length of the full thinking.
6. **Retest prompt caching.** The prompt cache bills earlier turns, including their thinking, at the cache read rate, which differs by model. Certain changes invalidate the cache while thinking is in use. Keep the thinking settings the same from request to request so that the cache keeps matching.
7. **Compare effort levels.** At a lower effort level, Claude thinks less often and for less time. Hard tasks can lose quality, so run the comparison on your own prompts.